The `modernize-brief` command of the code-modernization plugin treats Phase 1 as a pilot and the Modernization Brief as a hypothesis. When a phase's units share one recipe, as in an uplift (same-stack version bump) over many projects or a transform (cross-stack rewrite) over many similar modules, one representative unit is named as its first slice in the entry criteria. Regenerating the brief after the pilot is the normal path. The command's stated reason is: "Legacy systems hide their surprises in the build and the runtime, not the source."